**Retiring `"drop_block"` from a conversation**

`"drop_block"` is the `prefix_mismatch_behavior` value (beta header `thinking-binding-controls-2026-08-01`) that has the Claude API discard invalid thinking blocks on preserved-thinking models such as `claude-sonnet-5-5`. It needn't stay on for the life of a conversation. To stop sending it, remove from the history the blocks it drops, and keep the thinking produced since. Provided nothing else has changed, the conversation then passes with `"error"`, the value that rejects invalid blocks with a 400.